**My Claude Security scan on Microsoft Foundry hit a refusal message. I thought flagged requests always got retried automatically?**

The retry is real, but it is not guaranteed on every provider. During a Claude Security plugin scan in Claude Code, automatic model fallback re-runs a request that a model's safeguards flag.

Three providers are the exception: Amazon Bedrock, Google Cloud's Agent Platform, and Microsoft Foundry. On those, a flagged request can end with a refusal message instead of being re-run. Which outcome you get depends on how your deployment is set up, so the deployment's setup is the thing to look at.